**Keeping proposed redrafts out of the policy library**

The policy library source directory is off limits as a destination for a proposed redraft. Three other places are allowed, depending on the situation: the matter workspace, meaning the per-matter folder, whenever one is active, and otherwise either the current working directory or somewhere the user specifies. These are the instructions that Claude receives from `/policy-redraft`, the skill in the regulatory-legal plugin of Anthropic's claude-for-legal GitHub repository that drafts marked-up policy changes.